Standard cost cannot tell an estimator whether the last job of the same kind made money, and a quote priced on it has to carry that reminder along with the label "standard cost (3rd preference, no actual-cost comparable)". Ranked above it is a current supplier quote, cited with how long it stays valid. At the top sits a real purchase price with PO number and date, since nothing else shows what the plant truly pays. This ranking governs material pricing in `quote-build`, a skill in Anthropic's Claude for Manufacturing plugin.